The `headers` list inside `auth` replaces the stored headers when you update a `bearer` Claude Tag Bundle credential, the type for an API key or token sent in an HTTP header. The Claude Tag API (beta, Claude Enterprise organizations only) doesn't merge lists: each list in an update takes the place of the one that was stored. A rotation therefore has to send every header that the credential needs, including headers whose values are the same as before.